**Q: Agency here, lots of clients. Any way to check every ad account at once with the Supermetrics plugin?**

Use portfolio-analyst, which is included in the Supermetrics Ads & Marketing Analytics plugin in the Claude marketplace. The listing describes it as a read-only health sweep across many ad accounts or agency clients in one pass, so it inspects the accounts without changing them. It is meant for users who manage several clients or accounts and ask questions such as "how are all my accounts doing". For a one-off review of one account, with findings ranked by severity, the plugin offers ad-account-audit.